Years ago, someone at a translation bureau set the randomness dial to zero so that glossary terms would come out consistently. After a switch to Opus 4.8, the Claude API refuses every request with a 400.

That dial is `temperature`, one of three sampling parameters along with `top_p` and `top_k`. Sending any of them returns a 400 on Claude Opus 5.6, Claude Sonnet 5.6, Claude Opus 5.5, Claude Opus 5, Fable 5/5.1/5.2 and Opus 4.8/4.7. The fix is to delete the parameter, not to adjust its value. One narrow exception exists: Claude Sonnet 5.6 can accept a default value before API version `2026-10-21`.

Claude Haiku 5.5 would not restore the setting either. It rejects a non-default `temperature` or `top_p` and any `top_k`, and on API version `2026-10-21` it rejects any value of all three.